**Decision guide: which Developer API key should a Claude API workload use?**

A Developer API key is a secret from the Claude Console that accompanies each request to Claude. Three questions narrow the choice.

*Who runs the workload?* When a tool asks for a key and you are its only user, give it a personal key, which acts as you. When the workload is shared or runs unattended and has to use a key, give it a service account key. That key keeps working after any one person leaves the organization.

*How many workspaces does it call?* Personal keys and service account keys each have a scope. With a scope of one workspace, the key works there and nowhere else, and it also dies if its owner loses access to that workspace or the workspace is archived. With organization scope, the key works in several workspaces, and in exchange every Claude API request has to say which workspace it targets through the `anthropic-workspace-id` header.

*Who can create it?* Service account keys come only from organization admins, so a developer who needs one for a nightly job has to ask an admin. An organization-scoped personal key can be created by organization developers as well as admins. The default workspace is a special case: it has no member list, so organization developers and admins may create personal keys and legacy workspace keys in it.

As an example, an organization developer whose own script calls Claude in two workspaces can create an organization-scoped personal key without help and add the header to each call. A team's shared batch job needs a service account key from an admin.